A market-research agent built on the Claude API works through dozens of turns per report, resending its growing conversation every time. The developer models what reusing already-sent input would do, and her calculation says the bill all but disappears. She wants an outside yardstick before showing it to anyone.

Anthropic publishes one for prompt caching in agent loops: a several-fold cost reduction at high cache hit rates. The current figures are on the Cost Optimization page and should be fetched from there, since per-model numbers change with each release. An estimate far beyond that range is a reason to recheck the inputs. She should confirm that only shared, byte-stable input was counted, that unique per-request payload was excluded, and that the cache-read rate came from the Pricing page for her model. The published range is directional; validation on her workload gives the real number.